A process owner wants AI help with dispatch rules and notification wording but also wants a record of who approved each change. Brandon Fuller, CTO of ABC Legal, gives two relevant principles in Anthropic's August 17, 2026 story on the company's use of Claude Managed Agents.

The first is to think of everything as code, including prompts, schemas, dispatch rules, notification templates and business configurations as well as traditional software. "Code is just structured text. LLMs are text engines," he said. "The more of your business you can turn into text in a repo, the more leverage agents give you."

The second is to use the pull request as the control surface: "If you want an agent involved in a decision, make the decision look like a pull request." Version control brings line-by-line comments, approval workflows and immutable audit trails, which suit both AI and human review.